**Q: We're measuring whether each patient succeeds or not, a plain yes/no result. What assumptions will Anthropic's clinical-trial-protocol skill spell out for sample size?**

That is a binary endpoint, such as the proportion of participants achieving treatment success at 6 months. In protocol Section 9.2, the skill from anthropics/life-sciences has Claude state the expected proportion in the control group (P1) and in the treatment group (P2), each based on similar trials, along with the absolute difference, P2 − P1. The test is a chi-square test or Fisher's exact test. Two-sided alpha is typically 0.05, and power is typically 80%. The allocation ratio (1:1 or a specified alternative), the sample size per arm and the total across both arms are given as well.